For diagnosing RavenDB with an AI agent, the Claude marketplace lists a plugin that takes the form of a diagnostics server using MCP. That server runs locally, and it is limited to reading, with no write access offered through its tools. The plugin carries the same name as the system it examines, RavenDB, and its marketplace page offers an "Add to Claude" link.